**Q: Our team runs Claude through Microsoft Foundry, and a sister team uses Amazon Bedrock. Is the SDK's retry-after-refusal feature limited to the direct Claude API?**

No, both teams can use it. The feature is called client-side fallback. It is an SDK middleware that takes a refused request and retries it on fallback models from a list that you supply.

It is in beta on each of these platforms:

- Claude API
- Amazon Bedrock, including bedrock-runtime
- Claude Platform on AWS
- Claude Models on Google Cloud, both Anthropic managed and Google managed
- Microsoft Foundry

One condition to check while wiring it up: the middleware acts only on the beta Messages method, such as `client.beta.messages.create`.